# Decision guide: confirming a plugin's install command in Claude Code

Most plugins install through `claude plugin install` with no questions. A confirmation step appears in two cases: the plugin's marketplace entry runs a command to install it, or the entry sets a `headersHelper` for its download. Claude Code then prints the command and asks `Run this command now? [y/N]`. How you answer depends on where the install runs.

| Situation | What to do |
| :- | :- |
| At your own terminal, reading the command first | Pass no flag and answer the prompt |
| At your own terminal, skipping the prompt | Pass `-y` (`--yes`) |
| A previous `--json` run reported the command's hash | Pass `--accept-command <sha256>` (v2.1.271 or later) |
| Claude would run it through its Bash tool, or a hook would | `-y` is ignored there, so run the command from your own terminal |

**Without a TTY.** When stdin or stdout isn't an interactive terminal, a run with neither `-y` nor `--accept-command` does not install the plugin. The output says the command was only displayed, and the exit code is `1`.

**Choosing between the two flags.** They are alternatives and can't be passed together. `-y` accepts the command that is displayed in the current run. `--accept-command` accepts the displayed command identified by the `sha256` that a previous `--json` run put in `shownCommand`.

```bash
# From your own terminal, no prompt
claude plugin install formatter@my-marketplace -y

# By hash, Claude Code v2.1.271 or later
claude plugin install formatter@my-marketplace --accept-command <sha256>
```